**Q: Error responses from the `ant` CLI can't be filtered, right? I thought field selection was only for calls that succeed.**

They can be filtered, through a separate pair of flags. `--transform-error` does for a Claude API error response what `--transform` does for a normal one, and `--format-error` is the error-side counterpart of `--format`. Here the error body is reduced to its `error.message` field, and `--raw-output` removes the quotes:

```bash
ant beta:agents retrieve --agent-id agent_011CZZVDfwpymJkThABEftc3 \
  --transform-error error.message --raw-output
```

One case needs care: if the `--transform-error` expression matches nothing in the response, the CLI prints the whole response body. A script that expects a short message should allow for getting the full body back in that situation.